**Rejected and preferred forms in anthropic-sdk-python**

The CLAUDE.md guide for contributors to Anthropic's Python SDK often states a rule as a pair: a form to avoid and the form to write in its place.

| Situation | Avoid | Write |
|---|---|---|
| Importing inside `src/anthropic` | `from anthropic... import` | `from ..._models import BaseModel` |
| Placing an import | A lazy import with no explanation | An import at the top of the module |
| Structured data | `@dataclass` | A `BaseModel` from `anthropic._models` |
| Holding unvalidated data | A lenient copy of a model | `BaseModel.construct()` |
| One primary argument, an SDK class instance | `tool_to_dict(tool)` | `tool.to_dict()` |
| Logic that only ever builds one object | A separate `resolve_*()` function | That object's `__init__` |

Some of the pairs allow an exception and some do not. The relative-import rule is stated as "always" and "never". The `BaseModel` rule applies everywhere, so a record used only internally is a `BaseModel` as well. The lenient copy is unnecessary because `construct()` already skips validation.

A lazy import is allowed when a comment says why it is there. One valid reason is that it keeps an optional or host-only dependency out of `import anthropic`. The `__init__` rule has an exception for the case where something rebuilds instances elsewhere, and the guide gives its aim in one sentence: "Less indirection is the point."

The method rule extends to helpers that several classes use. If the only callers of a helper are classes that share a base, the helper becomes a private method on that base class.